Kenji freelances for several startups, and their email testing needs differ: one has an age gate, another ships a phone app, a third sends coupons. He wonders whether a single add-on for Claude covers that range.

Proxy Mail QA, a Claude marketplace plugin that supplies test inboxes for app emails, includes six skills, each aimed at one kind of task:

- `account-email-audit` audits every account email an app sends.
- `age-and-region-testing` tests age gates, parental consent and country rules.
- `auth-regression-pack` runs a repeatable check of sign-up, password reset and invitation emails and links.
- `email-delivery-troubleshooting` finds out why emails aren't arriving.
- `marketing-email-testing` tests marketing and offer emails.
- `mobile-sign-up-testing` tests sign-up and related flows in mobile apps.

Kenji's three clients map to `age-and-region-testing`, `mobile-sign-up-testing` and `marketing-email-testing`.